**I assumed the Voila API plugin was just static docs that Claude reads. Does it come with anything runnable?**

It is more than written documentation. The Voila API plugin in the Claude plugin marketplace bundles scripts in two languages, Node.js and Python. According to the listing, these scripts let you query two things directly: live courier data and field requirements. They sit alongside the plugin's endpoint documentation, which spans nine categories including couriers, labeling and tracking. So a developer working with the Voila shipping API gets both a reference that Claude can draw on and a way to look up live courier information with the bundled scripts.